**`id`, `tool_use_id` and `custom_tool_use_id` (Claude Managed Agents, Rust SDK)**

Three field names point at a tool call's ID in the Rust event types of Claude Managed Agents (beta). `call.id` is on the call itself. `tool_use_id` is on the `UserToolConfirmation` echo, next to `result`. `custom_tool_use_id` is on the `UserCustomToolResult` event. With `approved` as a `HashMap` of approved custom tool calls, all three work as the same key:

```rust
approved.insert(call.id.clone(), call);       // on AgentCustomToolUse
approved.remove(&echo.tool_use_id);           // on UserToolConfirmation
approved.remove(&result.custom_tool_use_id);  // on UserCustomToolResult
```